A real estate marketplace is porting its Slack administration tool from Java to PHP, with a Go worker alongside. The developer copies field names over from the Java version and overlooks that the capitalization differs between languages.

The tool uses the Claude Tag API, a beta API that manages Claude Tag in Slack and is available to Claude Enterprise organizations only. Its channel and workspace ID fields have these names in the SDKs:

| API name | Java | PHP | C#, Go |
| --- | --- | --- | --- |
| `slack_channel_id` | `slackChannelId` | `slackChannelID` | `SlackChannelID` |
| `slack_workspace_id` | `slackWorkspaceId` | `slackWorkspaceID` | `SlackWorkspaceID` |

Java ends each name in `Id`, and PHP ends it in `ID`. C# and Go also end in `ID` and start with a capital `S`. Whatever the spelling, the field holds Slack's own ID in a query parameter and the API-issued `id` in a request body or response.